Printing an agent message twice, or acting again on a tool call that was already answered, is what a Rust client for Claude Managed Agents (beta) risks if it replays a session's history unfiltered after a reconnect. The fix starts before any drop: note each event's ID as you handle it, for example in a set.

```rust
let mut handled = std::collections::HashSet::new(); // event IDs already handled
```

On reconnect, consult that record and skip the matching events while reading `events.list(&session.id).auto_pager()`, where `events` is `client.beta().sessions().events()`.